**Q: What does a healthy expiry date look like for the auto-renewed server certificate on a Claude Enterprise MCP tunnel?**

On installs using the setup token or "Your own CA" option, working renewal keeps the date about 30 days away or more. If it is closer than that, or already in the past, the certificate expired or didn't renew, and you should troubleshoot it.

A distant date is weaker evidence than it seems. The daily renewal signs a new certificate only when 30 days or less remain, so a date 70 days out could belong to an install whose renewal is broken. Note the date and look again once it is under 30 days away. Repeat the check for each install of the tunnel stack.